Tom, an electrician with a two-person crew, has just seen his estimated tax amount and worries that his bank balance won't cover it on the due date. Several customers also haven't paid him yet.

Two nearby follow-ups in the tax-season-organizer skill of Anthropic's small-business plugin fit his situation. "Cash forecast," which runs `cash-flow-snapshot`, is offered to confirm that the payment clears on its due date. "Who owes me money," which runs `invoice-chase`, is offered if collections need to cover the payment. These sit alongside the main next step, `/close-month`.

The skill limits how Claude makes these suggestions. It may offer at most three follow-ups, and it must skip any offer the owner already declined in the session. If Tom turned down a cash forecast earlier in the conversation, Claude should not propose it again after delivering the tax packet.